Dynamic workflows and delegation to other agents are configured together on a Claude Managed Agents agent. Workflows stay on unless they are disabled, while the agents available for delegation are listed as a roster under `predefined_agents`. Both settings sit inside one object:

```
{
  type: "multiagent_20261001",
  subagents: {type: "enabled", predefined_agents: [...]},
  workflows: {type: "enabled"}
}
```

`agents.create()` receives this object through its optional `multiagent` field.